**Stored messages must include what the code inserted**

A stored message in a Claude API application should contain any context that the application's code added to it, such as a text block naming the current branch. If only the user's typed words are saved, the next request sends something different before the same thinking. On Claude models with preserved thinking, a changed earlier message can make the thinking after it invalid, and the request then fails the prefix check and can get a 400 error.